Not every self-hosted Claude Managed Agents setting can be supplied both ways. For some, no `CMA_` environment variable exists, so the value has to be written in the YAML settings file; the configuration reference labels these "File only". Others have the opposite limit, and putting one in the settings file keeps the server from starting. Those carry the label "Environment only".